**Can an MCP client supply tokens for third-party APIs?**

An MCP server that needs a third-party API on a user's behalf might seem able to reuse the client's token, or to ask the client to fetch extra tokens and forward them. The Model Context Protocol's Security Best Practices document security concerns that rule out both approaches. For that reason, the authors of the URL Mode Elicitation proposal dismissed each one, and chose out-of-band browser interactions that bypass the client. That proposal is SEP-1036, created 2025-07-22 and now Final; protocol changes made after its finalization appear only in the current specification and its changelog.